**Should we keep Claude Tag's connections to a minimum?**

*I'm wary of linking Drive to our Slack channel. Wouldn't that let Claude surface people's own files? Fewer tools seems safer.*

That worry rests on a mistaken picture of how access works. In Claude Tag, connections are the tools an admin has linked for a particular channel, such as GitHub or Drive. They are scoped to the agent's identity, which means granting one to a channel does not expose anybody's personal data.

Keeping the list short also has a cost. The more connections a channel has, the more sources Claude can join together, and the more useful its results become. Broad access is the recommended habit, and your admin is the person who links the tools.